With the bug fixed, the team behind a sheet-music transposition app is ready to move forward again from the release it rolled back to. It runs self-hosted Claude Managed Agents on Docker Compose. Some old arrangements belong to sessions that staff archived, and a few sessions disappeared when a database backup was restored. The developer figures those files are safe because automatic deletion is switched off.

They aren't. Idle cleanup, which deletes `/workspace` files after a session has been idle for a set time, is only one way to lose them. The upgrade itself deletes the volumes, meaning the on-disk file storage, of sessions that were archived, deleted or lost in a restore. It does so even with idle cleanup off.

The developer copies the volumes of all three kinds of session first, and starts the upgrade only when those copies exist.